**Why one fraud-skill table skips two rows and reads Latin-1**

A quoted AMA copyright cell that spans several lines in Latin-1, followed by a header row with a newline inside `"HCPCS/\nCPT Code"`, opens one of the reference files of the anthropics/healthcare fraud-detection skill. To get past both rows, the ingest names its columns explicitly and uses:

```
opts: {skip:2, encoding:'latin-1', strict_mode:false, columns:{…}}
```

Values such as `"2 Date of Service Edit: …"` carry a number that a `select` extracts as the integer `mai`. The table built this way is `mue`.